Devon's AWS profile uses a helper program that prompts him before handing over credentials. Each time he sets up Claude Code for Amazon Bedrock, the credential check gives up after a minute, and he is tempted to just make it wait far longer.

Two causes commonly make Claude Code's Bedrock setup wizard time out waiting for AWS. The first is a network or proxy that stalls requests to AWS, including the SSO token refresh. The second is a credential helper still waiting for input that Devon can't see.

A longer limit is the right fix in one case only: the credential helper in his AWS profile legitimately needs more than 60 seconds to prompt him. Then he raises the limit with an environment variable whose value is in milliseconds, for example two minutes:

```bash
export CLAUDE_CODE_AWS_CHAIN_RESOLVE_TIMEOUT_MS=120000
```

If the stall is in his network or proxy, Devon should repair that instead.